`ENABLE_CUSTOMIZED_UI_FLAG` turns on Custom UI mode in the Zoom Meeting SDK for Windows. It is assigned to `obConfigOpts.optionalFeatures` on the `InitParam` before `InitSDK` is called:

```cpp
InitParam initParam;
initParam.strWebDomain = L"https://zoom.us";
initParam.emLanguageID = LANGUAGE_English;

// CRITICAL: Enable Custom UI mode
initParam.obConfigOpts.optionalFeatures = ENABLE_CUSTOMIZED_UI_FLAG;

SDKError err = InitSDK(initParam);
```

With the flag set, the SDK creates no UI at all and the app must provide everything. Left unset, the SDK creates its own default meeting window.